**Q: What can an attacker actually do if my Zoom OAuth flow has no `state` parameter?**

The Zoom plugin for Claude, a partner-built plugin in anthropics/knowledge-work-plugins, describes a Cross-Site Request Forgery (CSRF) attack on its OAuth state-parameter page. First, the attacker initiates an OAuth flow and gets an authorization code in the callback. Next, the attacker tricks the victim into visiting the app's callback URL with the attacker's code attached. The victim's app exchanges that code and links the attacker's Zoom account to the victim's app account. According to the page, the result is that the attacker has access to the victim's app data. The `state` parameter, a random value stored in the user's session and verified in the callback, is the page's defense against this sequence.